Amira runs storage for a records team and needs to estimate how much disk space a batch of Claude artifacts will take before she downloads them. Her earlier workaround was to fetch a sample and count the characters in each one.

The Claude API compliance endpoint `GET /v1/compliance/apps/artifacts/{artifact_version_id}` gives her the figure directly. The `size_bytes` field in its response is a number: the size, in bytes, of the artifact content when encoded as UTF-8. It measures bytes, not characters, so it is the right value to add up for text saved in that encoding.

Since this endpoint returns metadata without the content body, Amira can request each version, sum `size_bytes`, and plan capacity without fetching any artifact text.